`client.beta.user_profiles.eligibility_lists` in the Anthropic Python SDK retrieves the zero data retention (ZDR) eligibility list from the Claude API in two requests. `list` finds the newest version for the `efs_edc_20261119` policy, and `download` fetches that version's CSV by ID. Both need the `platform-efs-attestation-2026-11-05` beta, which the SDK and the CLI send automatically.

```python
import anthropic

client = anthropic.Anthropic()

page = client.beta.user_profiles.eligibility_lists.list(
    policy="efs_edc_20261119",
    limit=1,
)

for version in page.data:
    file = client.beta.user_profiles.eligibility_lists.download(version.id)
    file.write_to_file("eligibility_list.csv")
```